A systems administrator is reviewing a colleague's Zoom app, which reads only one kind of usage data yet asks for access to the whole Dashboard. He asks whether smaller permissions exist.

They do. Besides the broad `dashboard:read:admin` and `dashboard:master`, Zoom's classic OAuth scopes (named app permissions) include six narrower admin read scopes for Dashboard data. The partner-built Zoom plugin for Claude, in anthropics/knowledge-work-plugins, lists them in `skills/oauth/references/classic-scopes.md`:

```
dashboard_crc:read:admin        CRC usage statistics
dashboard_home:read:admin       overview for Meetings and Zoom Rooms
dashboard_im:read:admin         team chat messages and message types
dashboard_meetings:read:admin   meetings information
dashboard_webinars:read:admin   webinar information
dashboard_zr:read:admin         Zoom Room usage and information
```

Each has its own shorter list of associated APIs. He can compare the calls the app makes with those lists and pick the scope that contains them, such as `dashboard_webinars:read:admin` for an app that only reads webinar data.